A product manager new to Claude Code notices that her colleague's conversation shows far more lines than hers. His menu also has a choice that hers lacks.

They are using different transcript view modes in the Code tab of Claude Desktop. A view mode sets how much detail the chat shows, and there are three:

| Mode | What appears |
| - | - |
| **Normal** | Full text responses, with tool calls collapsed into summaries |
| **Thinking** | Claude's thinking, with tool calls collapsed into summaries |
| **Verbose** | Every tool call, file read, and intermediate step, plus Claude's thinking |

His longer transcript fits Verbose. The entry missing from her menu is Thinking, which is listed only after Claude has produced thinking in the session she is viewing. Modes are chosen under **Transcript view** in the **⋯** menu after the session title.